**Q: Does Claude's computer use tool still need a beta header, and is it limited to one click or keystroke per turn?**

Neither holds for the newer version. On August 19, 2026, computer use left beta on the Claude API as a toolset named `computer_toolset_20260801`. It required no beta header and supported batch actions, meaning several actions in a single turn. It also enabled `zoom` by default and allowed per-member configuration through `configs`. At release it was available for Claude Fable 5, Claude Mythos 5, Claude Opus 5, Claude Sonnet 5, and Claude Opus 4.8.

Earlier beta versions, such as `computer_20251124`, remained available. Moving an existing integration over is more than a rename, because both the request shape and your tool handling change.